The SAE report form in Anthropic's clinical-trial-protocol skill records a serious adverse event (SAE) for the sponsor. It contains the participant's study ID, initials, age and sex; the event term, start/stop dates and outcome; the seriousness criterion met; the CTCAE (Common Terminology Criteria for Adverse Events) grade; relationship to the intervention; expectedness; action taken with the intervention; concomitant medications and procedures; and an investigator narrative. Follow-up reports are submitted as new information becomes available, and a final report is filed when the SAE resolves or stabilizes.